**Something broke inside my MCP server while it was handling a resource read. The resource exists, my code just failed. Which error code fits?**

Use `-32603`. The Model Context Protocol (MCP) specification version 2026-07-28 says that servers SHOULD return this JSON-RPC error code for internal errors while handling resource requests.

Keep it separate from the not-found case. When the requested resource does not exist, the server MUST respond with `-32602` (Invalid Params) instead. The two rules also differ in strength: `-32602` for a missing resource is mandatory, while `-32603` for an internal failure is a recommendation. Since your resource exists and the problem is on the server's side, `-32603` is the code that describes what happened.